The `tool_choice` restriction on forced tool use in the Claude API is specific to certain models. Claude Fable 5 and Claude Opus 5 accept both `{"type": "any"}` and `{"type": "tool", "name": ...}`, the values that require a tool call. Models such as Claude Fable 5.1, Claude Opus 5.5, and Claude Sonnet 5.6 reject those two with a 400. On the rejecting models, `{"type": "auto"}` and `{"type": "none"}` are unaffected.